**`renderExistingVideos` in the Zoom plugin's Video SDK Web reference**

`renderExistingVideos` is the Zoom plugin's example function for showing participants' videos after a mid-session join with the Zoom Video SDK for Web. It waits about 500 ms after joining, then loops over all users. For each one who has `bVideoOn` true and isn't the current user, it attaches video at 360p and appends the element to that user's container.

```javascript
import { VideoQuality } from '@zoom/videosdk';

const renderExistingVideos = async () => {
  await new Promise(resolve => setTimeout(resolve, 500));

  const stream = client.getMediaStream();
  const users = client.getAllUser();
  const currentUserId = client.getCurrentUserInfo().userId;

  for (const user of users) {
    if (user.bVideoOn && user.userId !== currentUserId) {
      const element = await stream.attachVideo(user.userId, VideoQuality.Video_360P);
      document.getElementById(`video-${user.userId}`).appendChild(element);
    }
  }
};
```